Gym members watch workout plans appear on a tablet driven by Go. At first the developer dumped each incoming item with `%v` and picked the words out using string matching, a workaround that is fragile and ugly.

The Claude API Go SDK offers `AsAny()` so that a type switch can identify the concrete type of a streamed value. On a stream from `client.Messages.NewStreaming`, reaching text takes two such switches. The first, on the event, matches `anthropic.ContentBlockDeltaEvent`. The second, on that event's `Delta`, matches `anthropic.TextDelta`, whose `Text` field is the chunk to display.

```go
for stream.Next() {
    event := stream.Current()
    switch eventVariant := event.AsAny().(type) {
    case anthropic.ContentBlockDeltaEvent:
        switch deltaVariant := eventVariant.Delta.AsAny().(type) {
        case anthropic.TextDelta:
            fmt.Print(deltaVariant.Text)
        }
    }
}
if err := stream.Err(); err != nil {
    log.Fatal(err)
}
```

Events and deltas of other types match no case here and print nothing.